Every so often, a nightly job run by a platform engineer named Oksana fails with a 404. The job lists the company's cloud-run Claude sessions and then fetches each transcript, and the failing ID was on the list moments earlier.

She should check the session's `status`. In the Compliance API, remote sessions (Cowork sessions running in Anthropic-managed cloud environments) can be `pending`, a brief transient state that resolves before any transcript content exists. The two endpoints handle it differently. List remote sessions (`GET /v1/compliance/apps/sessions/remote`) includes `pending` sessions in its results, while the messages endpoint, which serves transcripts, returns 404 for them.

The fix is to read `status` on each list entry and skip the transcript request when it equals `pending`. Nothing is missed at that moment, because no transcript content exists yet. Oksana's job can note the session's `id` and request its transcript on a later run.